Audit logs in Claude are available for Enterprise organizations only. They record events in the organization, such as user sign-ins, invites, project changes and single sign-on (SSO) changes, with a timestamp and information about the actor when it is available. An organization that isn't an Enterprise organization has no access to this feature. Within an Enterprise organization, Owners and Primary Owners are the roles that can export the logs.